Olu's project has a web client and a separate backend, and he keeps rewriting one setup back and forth depending on which he wants Claude to start. The Code tab of the Claude Desktop app lets a single project define several preview servers. The `configurations` array in `.claude/launch.json`, the file that describes how preview servers start, can hold multiple entries, and each needs a unique `name` that identifies the server:

```json
{
  "version": "0.0.1",
  "configurations": [
    {
      "name": "frontend",
      "runtimeExecutable": "npm",
      "runtimeArgs": ["run", "dev"],
      "port": 3000
    },
    {
      "name": "api",
      "program": "server.js",
      "port": 8080
    }
  ]
}
```

Here the frontend starts through npm and the API runs as a script with `node`. Both definitions stay in the file, so no more swapping is needed.